Rosa maintains an internal inventory application built on Microsoft technology, and she does much of her coding with Claude open beside her editor. Several times a day she leaves the conversation to look something up in Microsoft's documentation, and she wonders whether Claude could run those searches itself.

The Claude marketplace lists a plugin for this purpose, called Microsoft Learn. A plugin is an add-on that gives Claude an extra capability, and this one is meant for searching trusted Microsoft documentation to support development work. Its tagline reads "Search trusted Microsoft docs to power your development."

To get it, Rosa opens the listing at claude.com/marketplace/plugins/microsoft-learn and selects "Add to Claude", which opens in a new tab.